Google sign-in for the Claude for M365 add-in shows its OAuth consent screen at `accounts.google.com` and exchanges and refreshes tokens at `oauth2.googleapis.com`. Inference on Google Cloud uses the global endpoint `aiplatform.googleapis.com` and the regional endpoint `<region>-aiplatform.googleapis.com`, filled in with the organization's GCP region. A region of `us` or `eu` brings in two multi-region endpoints, `aiplatform.us.rep.googleapis.com` and `aiplatform.eu.rep.googleapis.com`. These are the domains an IT team allowlists for the Vertex AI direct connection path.